**What matching the other SDKs covers in anthropic-sdk-rust**

The anthropic-sdk-rust CLAUDE.md says that matching the other Claude SDKs also covers header semantics, model-visible strings and helper shapes. Its example of a helper shape is the accumulated stream returning the non-streaming `Message`. Where the SDK has them, matching covers client-side policies too, such as the non-streaming `max_tokens`/timeout guard.